**Q: Which Rootly MCP tools deal with escalation? Anything for seeing whether responders are free?**

Four escalation tools appear on the Claude marketplace listing for the Rootly MCP server, the server that gives AI agents access to Rootly's incident management platform:

- `create_escalation_policy`
- `create_escalation_level`
- `create_escalation_level_paths`
- `create_escalation_path`

Two of those names are easy to confuse: `create_escalation_level_paths` ends in the plural "paths," while `create_escalation_path` is singular and has no "level" in it. On the responder question, the listing includes a tool named `check_responder_availability`. It also lists `collect_incidents`, which is the tool on the page whose name refers to incidents directly.